A front-end engineer wants replies to appear word by word, but she worries that the text will flicker or shift when the finished message replaces the partial one.

Anthropic's SDK has a helper for this on Claude Managed Agents streams: `accumulateManagedAgentsEvent`. The road trip planner quickstart in anthropics/claude-quickstarts runs it in the browser, inside `src/lib/use-managed-agent-session.ts`. The helper folds `event_start` and `event_delta` previews, the early fragments of a reply, into one growing `agent.message` snapshot.

Previews are speculative, so the snapshot is a stand-in. When the buffered event arrives, meaning the complete event from the session's log, it carries the same id and retires the snapshot. Because the two ids match, the rendered part does not jump when the final message takes over.